A small studio is retiring its game-dialogue generator and assumes that Anthropic will notify the customers whose Claude organizations pay for its usage. It won't. Under Linked billing, the Claude Platform beta that bills an app's requests to a linked customer, deleting the app ends every connection at once and sends customers no email. The studio has to announce the shutdown itself.

Three other endings are equally silent:

* An Admin of the app's organization unlinks the customer in the Console.
* The app's back end reuses a refresh token more than 30 seconds after its first use.
* The test user who approved the connection is removed from the app's **Test users** list.

One more case sends no email but leaves billing in place: when a customer approves again with other scopes, a new connection replaces the old one and the customer stays linked.